To shrink requests, a tabletop-campaign assistant's developer plans two home-made trims: deleting earlier turns from long Claude API conversations in her own code, and dropping unused entries from `tools` partway through a session.

Both belong to a class of change that the `/claude-api cost-optimize` workflow gates. Whenever a plan includes a lever that edits conversation history, `system`, or `tools`, Anthropic's Preserved thinking page is required reading, and it governs which history edits are valid. On models that run the preserved-thinking check, a client-side edit of earlier turns invalidates later thinking. Every history edit also breaks the prompt cache from that point. The client-side prune recipes in Anthropic's cost guide and cost cookbook don't account for preserved thinking, so she checks her plan against the Preserved thinking page itself.